After a reorganization, an operations lead at a university has dozens of abandoned chat rooms to inspect, rename or remove through a script. The granular scopes reference in the Zoom plugin (Anthropic's knowledge-work-plugins repository) lists the OAuth permissions for account-level Zoom Team Chat channel endpoints:

| Operation | Scopes |
|---|---|
| Get a channel | `team_chat:read:user_channel`, `team_chat:read:user_channel:admin` |
| Update a channel | `team_chat:update:user_channel`, `team_chat:update:user_channel:admin` |
| Delete a channel | `team_chat:delete:user_channel`, `team_chat:delete:user_channel:admin` |
| Batch delete channels | `team_chat:delete:channels`, `team_chat:delete:channels:admin` |

Single-channel operations share the resource name `user_channel`, but removing many channels at once switches to the plural `channels`. A script that deletes one channel at a time and also deletes in bulk therefore touches two different delete scopes. The separate, non-account-level Chat Channels endpoints use `channel` instead, as in `team_chat:read:channel`.